**Q: I'm in regulatory and medical writing. Which of my documents does Anthropic actually list as use cases?**

Anthropic's Claude Science product guide lists these as adjacent document and regulatory work for Cowork and Microsoft 365, with qualified human review before anything enters a regulated record:

- Protocol and synopsis drafting against the sponsor shell
- CSR (clinical study report) section drafting from TLFs (tables, listings and figures)
- CTD (Common Technical Document) module authoring and gap analysis against current guidance
- SAE (serious adverse event) narrative drafting and QC (quality control)
- Medical information response drafting
- SOP (standard operating procedure) drafting, deviation write-ups and inspection-readiness summaries

The guide says these surrounding Claude surfaces take on the document load once results leave the lab.